A print shop connects four tools to its Claude organization, including a proof-checking assistant, and enters $100 as a general ceiling. The owner asks the assistant's developer whether each tool now gets $25.

It doesn't. In Linked billing, a beta part of Claude Platform OAuth, that ceiling is the customer's default cap, and it applies in full to each linked app that has no cap of its own. Four uncapped apps can each bill up to the $100 monthly default.

A member with the Admin or Billing role sets the default on the Linked platforms page of the Claude Console: under **Default spend cap**, click **Set default** or **Edit**. To move an app off its own cap, click the app, **Edit spend cap**, and then **Remove cap**. The app then uses the default cap, or has no cap when no default is set.